"Can we get better answers out of this thing without blowing the budget?" The question came from the finance lead at a small property management firm, and it landed on Darius, who had built the firm's Claude-based agent for sorting maintenance requests. The agent needed to be smarter on tricky cases, and spending was tight.

One approach aimed at that trade-off is the advisor strategy, presented in the Code with Claude session "Getting more out of the Claude Platform." The session's description says viewers will learn to "use the advisor strategy for a cost-effective intelligence boost." That is Anthropic's own framing, and it speaks to both halves of the question Darius was asked: more intelligence, at a cost that makes sense.

The description itself doesn't spell out the mechanics. For those, Darius can go to the session's page on claude.com and choose "Watch recording."